**Where the data-pull instructions for tax prep live**

Preparing a quarterly estimate or a 1099 list starts with getting data out of the owner's tools. Five ledgers are covered (MYOB, NetSuite, QuickBooks, Xero and Zoho Books), along with three payment services: PayPal, Square and Stripe. Instructions for all eight, plus the vendor-level fallback, are gathered in one place, `reference/connector-queries.md`, a reference file of the tax-season-organizer skill in Anthropic's small-business plugin.